Two outcomes remain possible even when an app has asked Claude Opus 5.6 to comment before every tool call: there may be no note at all, or a brief remark may arrive as a text block. Display code for the Claude Messages API needs to cope with each. The instruction itself belongs in the system prompt, as in this Python argument:

```python
system="Before each tool call, say what you found and what comes next."
```

The notes it asks for are progress updates, whose display setting (`thinking.display: "updates"`, beta `thinking-display-updates-2026-08-18`) is in beta.